Ines manages developer tooling for a small logistics company and keeps a spreadsheet of every add-on her engineers use. For each one she records who wrote it, where its files live and which version the documentation describes. One row is still blank: the add-on her team uses in Claude Code to commit, open pull requests and tidy branches.

That add-on is the Commit Commands Plugin. It lives at `plugins/commit-commands` in the anthropics/claude-plugins-official repository on GitHub. Its README names Anthropic as the author and gives the version as 1.0.1.

For the "what it does" column, Ines lists the plugin's three slash commands. `/commit` creates a git commit with a generated message, `/commit-push-pr` commits, pushes and opens a pull request, and `/clean_gone` removes local branches that were deleted from the remote.